**Walkthrough: following one late event through hourly axt-verify runs**

Suppose an organization on Claude Platform runs `axt-verify run` every hour against its Access Transparency transparency log, a beta feature. Daily is the minimum recommended frequency, and hourly is reasonable. An Access Transparency event has a `created_at` of Monday but is not listed on the Activity Feed until Tuesday afternoon, after newer events have already been read.

**Tuesday, 14:00.** The run loads the `--state` file left by the previous run. It fetches the latest checkpoint (the signed commitment to all log entries), verifies its signature and origin line, and proves the log is an append-only extension of the saved checkpoint. It does not resume reading at the newest event it saw. It starts 7 days earlier, measured by `created_at`, so the Monday event falls inside the window and is picked up. The overlap is longer than the feed's 2-business-day delivery time for this reason, and `--overlap` sets a different duration.

In this example the event's index is beyond the latest published checkpoint. The run marks it Pending, which is normal shortly after an event appears, records it, and saves the new checkpoint and its progress to the state file.

**Tuesday, 15:00.** A newer checkpoint now covers the index. The run rebuilds the event's leaf and verifies the inclusion proof against it, so the event becomes Verified.

**Later runs.** While the event stays in the window, each run compares it with what was recorded when it verified.

**The other branch.** Had no checkpoint covered the event within 24 hours, `axt-verify run` would have failed it.